A game studio has opened a new workspace in its Anthropic organization for a second title. Rafael, the developer who handles access, wants an existing identity rule to cover it, and then wants to confirm which workspaces the rule now includes.

In the Claude API, each federation rule has a `/workspaces` sub-path. POST on it adds a workspace to the rule, and GET on it lists the rule's workspaces:

```
POST /v1/organizations/federation_rules/{federation_rule_id}/workspaces
GET  /v1/organizations/federation_rules/{federation_rule_id}/workspaces
```

Rafael adds the workspace with the POST, then runs the GET to check the result. Neither call works with an Admin API key. Both need an OAuth access token with the `org:admin` scope, which he gets from `ant auth login --scope org:admin` or from a workload identity federation rule.